A tabletop-game narrator app assembles its own `messages` array and rewrites old turns to shorten long campaigns. After a move to Claude Fable 5.2, follow-up requests start failing with a 400 error.

The rewriting is the cause. On Claude Fable 5.2, editing earlier messages, rebuilding `system` or `tools`, or compacting on the client invalidates the thinking blocks that follow the changed content. Sending such a block back gets a 400 error. With `prefix_mismatch_behavior` set to `"drop_block"`, the API drops the block.

The fix is an append-only history: new turns go on the end and earlier content stays as it was. Any code that builds `messages` itself should be tested against `claude-fable-5-2`, and every `prefix_binding_mismatch` entry that the test turns up needs fixing.